**Two steps for giving a Managed Agents session its secrets**

An agent that calls an MCP server with a bearer token needs that token during its session. Claude Managed Agents, which is in beta, handles this in two steps. First, the token is saved as a credential in a container where Anthropic looks after it for the developer. Second, the container is attached to the session. That container is called a vault, and the field that attaches it to a session is `vault_ids`.